An administrator moved a Claude Code plugin's test job to an older build server. There, `claude plugin eval`, which scores a plugin against test cases, exited 1 before running any case and printed:

```text
git 2.30 is too old for claude plugin eval: it ignores the environment configuration (GIT_CONFIG_COUNT, added in git 2.31) that switches off the repository's git hooks and helper programs for the run. Install git 2.31 or newer.
```

The `git` on the server's `PATH` is older than 2.31. For each run, Claude Code switches off git hooks, credential helpers and other programs that a repository's git configuration can start. It does so through environment configuration that git reads only from version 2.31. Older git ignores it, so the suite stops rather than scoring runs where those programs could execute.

He installs git 2.31 or later, confirms with `git --version`, and reruns the suite. The check exists from Claude Code v2.1.283; without git, the command runs normally.